"Claude for nonprofits in action: getting started," a Claude Academy tutorial, shows the result of its one-time setup through a grant report. The report comes due weeks after Claude saved to memory a map of where the organization keeps everything. At that point Claude goes straight to the right tools and drafts the report for the operations lead who did the setup.